**How do I get PR Steward off one pull request without disabling it everywhere?**

You have two quick ways to stop PR Steward, the agent that pushes fixes to your GitHub pull requests, on a single pull request. Remove the `claude-pr-steward-watching` label, or post this comment:

```text
@claude stop
```

Make that command the whole comment, with no other text, and post it as a top-level comment. Stopping with a comment needs write access to the repository.

Either action concerns that one pull request. To turn PR Steward off or limit it on every pull request that you open, change your settings under **PR Steward** in **Settings > Code** on claude.ai.